**Responses from the single local session endpoint**

`GET /v1/compliance/apps/sessions/local/{session_id}` in the Compliance API (Claude Enterprise) returns the same session object as the list endpoint, with no envelope and no transcript content. A malformed ID gives 400 Bad Request. One 404 Not Found covers four indistinguishable cases: the session is outside the organizations the key can read (including under another parent organization), it does not exist, zero data retention is in effect for it, or all its calls have aged past retention.

```bash
curl --fail-with-body -sS \
  "https://api.anthropic.com/v1/compliance/apps/sessions/local/clls_01HxKpLmNoPqRsTuVwXyZaBc" \
  -H "x-api-key: $ANTHROPIC_COMPLIANCE_ACCESS_KEY" \
  -H "anthropic-version: 2026-10-21"
```